**I keep seeing "immersive" and "camera mode" mentioned for Zoom Apps, and I assumed they were two names for the same thing. Are they?**

They are separate app types. The Zoom plugin's In-Meeting Apps guide, in Anthropic's knowledge-work-plugins repository, describes an immersive app as one that uses the full-screen Layers API, with `runRenderingContext` and `drawParticipant` as its key APIs. Camera mode is a virtual camera overlay. The overlap you noticed is real in one respect, since both types rely on `runRenderingContext`. For camera mode, the guide gives the call with the view set to camera: `runRenderingContext({ view: 'camera' })`. The guide lists `drawParticipant` only for the immersive type.